**Same company, new question, new knowledge base**

Fresh policy documents and a fresh customer question, attached to an unchanged company, were the result of asking Claude for a further test case from one prompt template. The company remained Acme Corporation, while the values of the template's two variables, DOCUMENTS for the knowledge base and QUESTION for the customer's message, differed from the earlier case. This outcome appears in the example output of the Claude Cookbook's synthetic test data recipe, published in August 2024, whose Python notebook calls the Claude API with `claude-sonnet-5-5`.